**Checking whether the GitHub app is reachable for Claude Code cloud sessions**

To find out if the Claude GitHub App is installed and can be reached for your account, or to get instructions for connecting, installing or reconnecting it, open Settings › Connectors › GitHub. That information was introduced for cloud sessions on September 24, 2026, in Claude Code version 2.1.282, under the name Claude GitHub App status.